Lucas, a product manager, has been sketching a feature idea with Claude in a Slack direct message. It has taken shape, and he'd like to carry the whole exchange into his team's public channel with one command.

The `!fork` command in Claude Tag, which is Claude in Slack, continues a thread's conversation in a new thread, but it can't start from where Lucas is. Only threads in public channels can be forked. Threads in DMs, group DMs, and private channels are all excluded, because a fork would bring the conversation in front of a different audience.

Had Lucas held the discussion in a public-channel thread that Claude was part of, this would have worked from inside it:

```text
@Claude !fork #product-ideas turn this sketch into a short proposal
```

There `#product-ideas` would need to be public, with Lucas and Claude both members.